Adding a header in Anthropic PHP SDK middleware happens ahead of the signature on a cloud platform request, so the modified request is what gets signed. A middleware that sends follow-up requests has each one signed afresh. Both results come from timing: token refresh and the signing or authorizing of cloud platform requests take place inside the innermost `$next`, the closure that sends the request.